**`BetaCompactionBlock`: test it, do not print it (Anthropic C# SDK, beta)**

`BetaCompactionBlock` is what `TryPickCompaction` yields when a block in a beta Claude API response represents compaction. Two rules apply to its `Content` property. A null value means that compaction failed. A non-null value may include secrets, so it is never shown or logged. An application satisfies both rules by printing only the outcome of the null test.

```csharp
if (block.TryPickCompaction(out BetaCompactionBlock? compaction))
{
    Console.WriteLine($"compacted: {compaction.Content is not null}");
}
```